A graduate student in linguistics uses Claude Code for her analysis scripts. She has just heard that its file edits can be confined to her project, and she asks her lab's technician whether anything similar exists for the files it looks at.

Something similar does exist. When Anthropic announced `permissions.blockWritesOutsideWorkingDirectories`, Claude Code already had a corresponding control for reading. The changelog entry says, "Reads already have a matching setting." The read setting came first, and the newer one handles the writing side.

For writes, she sets `permissions.blockWritesOutsideWorkingDirectories` on Claude Code 2.1.314 or later. The Write, Edit, and NotebookEdit tools then refuse paths outside her working directories in every permission mode. Shell commands, MCP tools, and hooks are not covered by that write setting, and sandboxing limits where shell commands write.